Before an annual planning offsite, Amara, head of product at an education technology company, is asked where the market is going. She has opinions but no list of places to look.

Anthropic's product-management plugin (repository anthropics/knowledge-work-plugins) includes a competitive-brief skill that names seven sources for identifying market trends:

1. Industry analyst reports: Gartner, Forrester and IDC, for market sizing and trends.
2. Venture capital: investment themes signal where smart money sees opportunity.
3. Conference themes: what events focus on and which topics draw the biggest audiences.
4. Technology shifts: new platforms, APIs or capabilities that enable new product categories.
5. Regulatory changes: new regulations that create requirements or opportunities.
6. Customer behavior changes: evolving expectations such as mobile-first, AI-assisted or privacy-conscious.
7. Talent movement: where top people are going and which skills are in demand.

Amara can work through all seven before the offsite.